Fallback state, in Claude Platform's beta client-side fallback feature, is an object that holds which model answered in a conversation. The feature itself is SDK middleware that retries refused requests on a developer's listed models. For the record to carry from turn to turn, each request of the conversation has to receive the same state object. When it is left out, nothing keeps track of the answering model, and each new turn is sent to the first model again.